Restoring a backup of self-hosted Claude Managed Agents returns four kinds of records to how they were when the backup was taken: agents, environments, vault credentials, and sessions. Whatever you changed on them afterward is undone. With the old server running and your client pointed at it, repeat those changes before starting the sandboxes. An agent that you archived after the backup, for example, has to be archived again.